**Two quick ones on root-cause-capa in Claude for Manufacturing: what if my sensor file misses the hours when the defect happened, and what if two causes look equally likely?**

For the first case, the root-cause-capa skill tells Claude to say that the sensor export does not cover the event window. Claude is not to take readings from just before or after and reason from that adjacent data as if it were the event. For the second case, the skill produces ranked candidate causal chains, not a single verdict, and when the evidence supports two candidates equally it tells Claude to present both. The tie is not to be broken artificially to hand over one answer.